**"The last run failed." and the temporary-problem warning**

"The last run failed." and "The last run didn't start because of a problem that's usually temporary." are two warnings under **History** for a Claude Code cloud scheduled task (research preview), and they share a next step. Click **Run now** to try again, or wait for the next run. For "The last run failed." there is one more detail: the failed run has no session that you can open.